**Parser broke once thinking appeared**

*Terse version: Python, Claude API, `response.content[0].text` started failing on some responses. Used to work. Why?*

Your code assumes that the first content block holds the answer. When a response includes thinking, it starts with a `thinking` block, and that block has no `text` field. Position in the list isn't a reliable guide, so select blocks by their `type` and read the answer from those of type `text`:

```python
answer = "".join(
    block.text for block in response.content if block.type == "text"
)
```

This works whether or not a given response begins with thinking, which matters because some responses contain no thinking block at all.